A data engineer is about to run a long terminal job that labels customer reviews for an electronics shop. His plan for checking the setup was to send a test request and later look for it on the Google Cloud Marketplace bill.

The `ant` command-line tool (latest release, 1.43.0 or later) gives a direct check:

```bash
ant auth status
```

When `ant` is set up for Claude Models on Google Cloud (Anthropic managed), the Anthropic-operated Claude API reached through a Google Cloud project, this command shows `Google Cloud` as the active credential. The check matters because other credentials outrank the Google Cloud settings, among them `ANTHROPIC_API_KEY`, `ANTHROPIC_AUTH_TOKEN` and `ANTHROPIC_PROFILE`. If a different credential is active, the engineer clears such variables, confirms that the project and workspace ID are set, and runs the command again.